The `temperature`, `top_p`, and `top_k` parameters should be omitted from requests to Claude Haiku 5.5. The guidance covers all three of them, so a request to `claude-haiku-5-5` on the Claude API should include none. Code that fills in any of these values automatically should skip them when the target model is Claude Haiku 5.5.